# Decision guide: pointing Claude Code at code, files, images or a browser

Releases 2.0.72 through 2.0.74 of Claude Code added or sped up several ways to reach material during a session. Match the need to the feature.

| Need | Feature | Version and date |
|---|---|---|
| Jump to a definition, find references, read hover documentation | LSP tool | 2.0.74, December 19, 2025 |
| Control a browser from Claude Code | Claude in Chrome (Beta) | 2.0.72, December 17, 2025 |
| Name a file in the prompt | @ mention suggestions | Faster in 2.0.72 |
| View an attached image | Clickable `[Image #N]` link | 2.0.73, December 19, 2025 |
| Find a plugin | Search on the plugin discover screen | 2.0.73 |

Questions about symbols in code suit the LSP tool. LSP stands for Language Server Protocol, and the tool was added for code intelligence features such as the three in the first row.

Browser work calls for Claude in Chrome. It was released as a beta and works with the Chrome extension at https://claude.ai/chrome.

When you already know the file, use an @ mention. The roughly 3× speedup reported for these suggestions applied to git repositories.

An `[Image #N]` link opens the attachment in the default viewer. On the plugin discover screen, typing filters by name, description or marketplace.

Two keyboard changes shipped alongside these features. In 2.0.72 the thinking toggle became Alt+T rather than Tab, to avoid accidental triggers, and 2.0.73 added alt-y to cycle through kill ring history after a ctrl-y yank.